An open-source author ships a tabletop adventure game with a few saved opening scenes, recorded with her own Claude account on Claude Fable 5.2. Players load those scenes using their own API keys. Nothing errors, and she wonders whether the model's saved reasoning travels along.

It doesn't. Thinking blocks, which hold the reasoning the model produced in a turn, are tied to an account on Claude Fable 5.2 and Claude Mythos 5.2. They work only in the account that generated them or in one linked to it. If an unrelated account submits one, the API removes that block before it reaches the model, and the request goes through successfully. Her players therefore get a normal response, produced without her recorded thinking. A successful call is no evidence that the blocks were used.